**Q: Cardiac safety cutoffs in Anthropic's clinical-trial-protocol skill?**

The clinical-trial-protocol skill in Anthropic's life-sciences repository includes ECG and cardiac assessments in its safety analyses where they are applicable, and it tracks two measures. For the QTc interval (the QT interval on the ECG, corrected for heart rate), the plan reports mean, standard deviation and change from baseline, along with the frequency of QTc >480 ms or an increase >60 ms. For LVEF (left ventricular ejection fraction), it reports the same mean, standard deviation and change from baseline, along with the frequency of LVEF decline >10% or LVEF <50%.